A campsite-availability checker has reused the reply-building function from an older custom tool. It matches IDs correctly, but it knows nothing about toolsets, and the developer wants to know what must change now that Claude drives webpages.

With Claude's browser use tool (`browser_toolset_20260801`), the part of the application that drives the browser and produces tool results is called the executor. Its output goes back in a `user` message containing one `tool_result` for every `tool_use` block. Each result echoes `toolset_name`:

```json
{
  "role": "user",
  "content": [
    {
      "type": "tool_result",
      "tool_use_id": "toolu_01NRLabsLyVHZPKxbKvkfSMn",
      "toolset_name": "browser",
      "content": [
        { "type": "text", "text": "Navigated to https://example.com/docs" }
      ]
    }
  ]
}
```

The function needs to copy `toolset_name` onto all results, including the second and later ones. It must also answer every call, since the Messages API rejects the next request otherwise.